**I've budgeted a big backfill so it never crosses our Claude API rate limits. That guarantees zero 429s, correct?**

No. Staying under your rate limits removes one cause of a 429 `rate_limit_error`, and others remain. The one most relevant to a backfill is ramp limits: a sharp increase in your organization's usage can cause a 429 even while you're below every rate limit. A job that takes your traffic from quiet to heavy in one step fits that description, whatever its peak rate.

Keep 429 handling in the job regardless of your arithmetic. The same status also appears when the organization reaches its usage tier's monthly spend cap, a case that keeps failing until access resumes and that the error code lets you identify.